`allowed_hosts` handles destinations and `injection_location` handles placement on a Claude Managed Agents environment-variable vault credential. The first, nested under `networking`, scopes the hosts that a substituted request can target. The second, shaped `{header: bool, body: bool}`, scopes the parts of the request into which the secret is substituted. The settings are independent of each other. A credential has a single `injection_location`, and it applies across all of the allowed hosts.